Gabriel's release-notes plugin for Claude Code works only when a second plugin from his marketplace, `deploy-helper`, is switched on too. His README opens with a bold reminder to install both, and new teammates keep missing it.

He can declare the requirement instead. When a plugin needs another plugin from the same marketplace to be enabled, the author lists it in the `dependencies` array of `plugin.json`:

```json
{
  "name": "release-notes",
  "dependencies": ["deploy-helper"]
}
```

Each entry is either a bare name, as here, or an object with a semver `version` range. When a user installs `release-notes`, Claude Code installs and enables `deploy-helper` as well. If Gabriel later declares a range, it resolves against git tags, so the releases of `deploy-helper` should be tagged.